**Uploading a Skill through Google Cloud (Anthropic managed)**

*My team reaches Claude through Google Cloud, the Anthropic managed option. What URL and credentials do I use to create a Skill, and where does the workspace go?*

The project and the workspace both go in the URL path, with `global` as the location. For credentials, the bearer token comes from `gcloud auth application-default print-access-token`. The beta Create Skill request is multipart form-data with `anthropic-version: 2026-10-21`:

```bash
curl https://claude.googleapis.com/v1/projects/$ANTHROPIC_GOOGLE_CLOUD_PROJECT/locations/global/workspaces/$ANTHROPIC_GOOGLE_CLOUD_WORKSPACE_ID/invoke/v1/skills \
    -H 'Content-Type: multipart/form-data' \
    -H 'anthropic-version: 2026-10-21' \
    -H "Authorization: Bearer $(gcloud auth application-default print-access-token)" \
    -F 'files[]=@/path/to/file'
```

Notice the `invoke` segment that sits between the workspace ID and `/v1/skills`.